Suppose a batch replays saved Claude conversations after your code rewrote their system prompts, and no item gets "The block is bound to a different conversation." The absence of that 400 error doesn't show that the histories are intact. A rewritten `system` prompt still invalidates the thinking blocks that follow it, on models with preserved thinking such as `claude-opus-5-6`. Message Batches items never receive this error while `prefix_mismatch_behavior` is unset. Their invalid blocks are dropped by the API or, on some models, can be let through.